The claude-code-playground Individual Contributor License Agreement (CLA) v2.2 applies to contributions both present and future that a contributor submits to Anthropic, PBC. Anthropic, PBC makes a commitment in return: it shall not use those contributions in a way that is contrary to the public benefit, or in a way that is inconsistent with its bylaws in effect at the time of the contribution.